**Q: Our subscription numbers live in Baremetrics. Is there a way for Claude to look at them, and could it change anything by accident?**

The Claude marketplace lists a plugin called Baremetrics that connects Claude to Baremetrics SaaS (software as a service) analytics. Its listing describes it as "Read-only access to Baremetrics SaaS analytics — metrics, customers, subscriptions, plans, charges, and events." Read-only means that Claude can retrieve data in those six areas through the plugin but cannot use it to create, edit or delete records. The plugin's page in the marketplace has an "Add to Claude" button for adding it.